For a ferry operator's timetable agent, shell commands run on the company's own hosts. A developer copied a list of permitted hostnames over from an older cloud setup and assumed it would restrict what those commands could reach.

It does not. In Claude Managed Agents, an environment (the template that decides how a session's tools run) created with `config: {type: "self_hosted"}` executes `bash` commands, file operations and code in a container you control. That container is connected through a worker that polls outbound, while the agent loop remains on Anthropic's side.

Since the container is yours, egress is yours to control as well, and the environment's `networking` block does not apply. The copied `allowed_hosts` list therefore restricts nothing there. The developer should drop it and set the outbound rules in the ferry operator's own infrastructure.